**Briefing: who approves enforcement actions in the ip-legal plugin**

*Subject.* The cold-start-interview skill in the ip-legal plugin (GitHub repository anthropics/claude-for-legal) records an approver for each kind of enforcement action in the user's practice profile, the document the plugin keeps about that practice.

*Actions covered.* The interview asks about four actions in a single batch. They are an ordinary DMCA takedown, which the skill notes is often delegated to counsel or brand protection; a soft letter; a cease-and-desist letter (C&D); and filing suit, where the suggested approvers are the GC, the CEO or a business sponsor. The answers feed /cd and /takedown and are written to `## Enforcement posture` using the approval table in the template.

*Overrides.* The user is also asked what causes automatic escalation regardless of the default approver. The skill lists four common triggers: the counterparty is a current customer or partner, the counterparty is larger or better-resourced, the assertion involves a patent, or the matter is likely to attract press.

*Weight given to the setting.* In the skill's words, "sending a C&D starts a fight," and for that reason it ranks letter approval as the single most important setting in the plugin. The user confirms the approver for each letter type. When the cease-and-desist skill later drafts a letter, the draft is to pass through that approver and wait for sign-off before going anywhere.

*Effect of shared documents.* Some of these questions may never be asked. If the user shared practice documents earlier, the skill tells Claude to read each one and extract approval thresholds, enforcement triggers, OSS (open source) acceptable-use positions and clause defaults. Part 4 and Part 5 questions already answered are not repeated, ambiguous ones are confirmed, and the documents are listed under `Seed documents reviewed` in `## IP practice profile`.